In a busy Slack thread, operations coordinator Yusuf asks Claude to take an action in a connected tool, and the action needs his sign-off. He wants to approve it right there, and he is curious what his colleagues in the thread will see.

The Claude Code 2.1.300 changelog added a private approval card to Claude Tag for this case. When a connector action needs the user's approval, a card with two choices, Allow once and Deny, appears in the Slack thread. Claude asks instead of refusing.

The card is private to Yusuf. Other people in the thread see only that Claude is waiting on him. He picks Allow once to approve the action, or Deny to turn it down.